**Hiding, offering, installing or requiring a plugin**

An Owner on a Claude Team or Enterprise plan might want one plugin kept hidden, a second left for members to install themselves, a third installed for everyone, and a fourth required. Those four outcomes are the full set of choices for a plugin used in claude.ai and Cowork. The per-plugin control that selects among them is called availability, and it is set in Organization settings > Plugins & skills.